The `calculation-assumptions.md` file of the tax-season-organizer skill, part of Anthropic's Small Business plugin, contains only 2025 tax-year figures: every rate, bracket, wage base and due date. In its words, "The math does not go stale; the numbers do." When an owner asks about a different year, Claude is told neither to quietly reuse the 2025 figures nor to invent replacements. It must say that the figures are from 2025, then ask for current numbers or have the owner treat the result as a rough shape for the accountant to fill in.